Months of production logs sit on a server at a home-energy company whose Claude-powered advisor explains thermostat schedules. Needing a price for a 400-case test, an engineer starts averaging token counts from those old logs.

Historical logs are the wrong basis. To project the cost of a full eval of a Claude app (the run of every input example through the app, with each output graded), the method has three steps: run a pilot, read its `usage`, and multiply. A pilot is a small trial run of the eval itself. If the engineer pilots 10 cases, the measured usage is scaled by 40 to cover all 400. The pilot makes paid calls, so it starts only after the eval's owner gives an explicit OK. An empty `usage` in the pilot points to a runner bug and has to be fixed before anything is multiplied.